**Worked example: a file task in Unified Claude, from web to mobile**

This example follows one member of a Claude Team plan organization through a task in Unified Claude, the feature that joins chat and Claude Cowork in one conversation.

*Before the task.* The organization's admin goes to Organization settings > Capabilities and turns on Chat and Cowork unified. This is the setting that enables Unified Claude for the team.

*Starting out.* The member opens Claude on the web and begins a conversation. With the feature on, there is no choice to make between chat and Claude Cowork, and the conversation starts as a chat. The member asks a short question and reads the reply.

*The task grows.* Next the member asks for work that involves a file and needs code to be run. Claude carries the same conversation on in the cloud and returns the finished work.

*Changing devices.* The member leaves the browser and later picks the task up on mobile. Desktop would also have worked, since Anthropic's changelog says that a task started on the web can be picked up on either one.

*Counting the usage.* The two parts of this conversation may not draw equally on the member's seat allowance, the usage that the seat covers. Anthropic notes that tasks that run code or work with files can use more of the allowance than a quick chat, so the file work may have consumed more than the opening question did.